`data-studio-dashboard-brief` is a planning skill included in Data Studio Skills - Automations.app, a plugin listed in the Claude marketplace. It plans a Data Studio or Looker Studio dashboard (Looker Studio is the former name of Google Data Studio), chooses KPIs, and specifies a report layout for a real business decision.